The Adobe Experience Manager plugin in the Claude marketplace provides five tools. Its listing names them in this order:

- `list-aem-environments`
- `lookup-api-spec`
- `read-api`
- `write-api`
- `delete-api`

The letters "aem" in the first name are the abbreviation for Adobe Experience Manager. The other four names each contain "api", and the last three pair it with read, write and delete.